Cutting off Anthropic from an Enterprise Frontier Safeguards (EFS) bucket on Amazon S3 leaves the storage intact: the key, bucket and lifecycle rules persist, transcripts and review files keep expiring, and retained data waits for you to delete it. Only the seven IAM roles and their policies go, and a later `terraform apply` with unchanged values brings them back. Read "Stop using your bucket" in Anthropic's documentation first. Then, with the original region and variables (`user_profile_id` too, if used), run `terraform destroy` with `"-target=aws_iam_role.anthropic"` and `"-target=aws_iam_role.transcripts_and_review"`, expecting warnings about `-target`.